**Archiving a session thread through Google Cloud**

For Managed Agents (beta) on Google Cloud (Anthropic managed), archiving a session thread from the shell takes four variables: the project, the workspace ID, the session ID and the thread ID. The `gcloud` command supplies the access token inline.

```bash
curl https://claude.googleapis.com/v1/projects/$ANTHROPIC_GOOGLE_CLOUD_PROJECT/locations/global/workspaces/$ANTHROPIC_GOOGLE_CLOUD_WORKSPACE_ID/invoke/v1/sessions/$SESSION_ID/threads/$THREAD_ID/archive \
    -X POST \
    -H 'Content-Length: 0' \
    -H 'anthropic-version: 2026-10-21' \
    -H 'anthropic-beta: managed-agents-2026-04-01' \
    -H "Authorization: Bearer $(gcloud auth application-default print-access-token)"
```

That bodyless `POST` is the Google Cloud form of Archive Session Thread.